**Two groups called "Finance" in one Inference hooks policy**

If a Claude Enterprise organization has two groups both named "Finance", a rule in its Inference hooks AI security server that matches that name covers members of each. Should one group later be renamed, the rule stops applying to it. This follows from groups being reported by name, whether they were set up in claude.ai or came from an identity provider. The names appear as `name` values in the `actor.groups` field of the request.